**Q: I keep seeing "mods" mentioned for Claude Code. Is that just another word for plugins?**

A mod is a specific kind of Claude Code plugin. What sets it apart is an entry file called the hooks module, a JavaScript or TypeScript file containing functions that Claude Code calls when events happen.

You can get one in two ways. The first is to describe what you want in a Claude Code session and let Claude write it. The second is to write the files by hand, which is the way to learn how a mod's code works. Either route needs Claude Code v2.1.287 or later.